# Design note: organization settings that govern Claude Code cloud sessions

Claude Code cloud sessions run on cloud infrastructure, Anthropic-managed by default. They are available on Team plans and for Enterprise users whose seat includes Claude Code, as well as on Pro, Max, and Ultra. Several organization-level settings decide what members can do. Some concern `/web-setup`, the Claude Code CLI command that connects GitHub from a terminal through the GitHub CLI (`gh`).

| Organization setting | Effect |
| :- | :- |
| Quick setup (Team and Enterprise) | `/web-setup` is available only after an Owner turns it on. |
| Zero Data Retention enabled | Members can't use `/web-setup` or other cloud session features. |
| Customer-managed encryption keys (CMEK) | Cloud sessions can't be started. |
| HIPAA configuration applied | Members can't use `/web-setup`. An Owner can turn on cloud sessions after the unified HIPAA configuration is applied. |
| Auto mode turned off | The Auto permission mode doesn't appear. |

An Owner deciding on Quick setup should know what the command does. On confirmation, Claude Code sends the member's `gh` token to Anthropic, which keeps it encrypted with that member's claude.ai account. Their cloud sessions use it for GitHub access until it expires or they remove it. Sessions that the member starts personally can access every repository the token can access, with no Claude GitHub App involved.

Auto is the permission mode in which a classifier, and not the user, reviews Claude's actions. Where the organization leaves auto mode on and the option is grayed out on claude.ai/code, the fix is to select a model that supports it.